Retention policy APIs for Zoom team chat channels belong only to admin scopes within the classic `chat_channel` OAuth family, according to the Zoom plugin in Anthropic's knowledge-work-plugins repository. Reading a policy with Get retention policy of a channel is listed under two scopes, `chat_channel:read:admin` and `chat_channel:write:admin`. Changing one with Update retention policy of a channel is listed under just one of them, `chat_channel:write:admin`.